**Decision guide: is Update Plugin the right call?**

The Update Plugin endpoint of the Claude Plugins API (`POST /v1/organizations/plugins/{plugin_id}`) does one job: it picks which stored version of a Plugin members are served. Work through these questions before calling it.

**What kind of organization is it?** A Claude Enterprise organization can use the Plugins API. A Claude Platform (Claude Console) organization cannot, and enabling HIPAA readiness also rules an organization out.

**Who owns the Plugin?** The endpoint updates organization-owned Plugins. For a Plugin that a member owns, it returns 403.

**Is the change about installation settings?** If so, this is the wrong endpoint, since it does not write them. They are written at `/v1/organizations/plugins/{plugin_id}/installation_settings/{target}`.

**Which outcome is wanted?**

| Goal | Value of `served_version_id` |
|---|---|
| Roll back | An earlier version |
| Release a version that was stored without being served | That later version |
| Pin what members have now, with no change to it | The version already served |

**Should future API uploads keep changing what members receive?** If yes, do not call this endpoint. Every row in the table pins the served version, and after that, uploads through the Plugins API are stored without altering what is served. Neither the API nor claude.ai currently offers a way to unpin. A version from claude.ai might still change what is served after the pin.